**Forced tool use, prefill, and sampling parameters on Claude Opus 5.6**

Forced tool use, prefill, and sampling parameters are three examples of request settings that can make a call to Claude Opus 5.6 (model ID `claude-opus-5-6`) fail with a 400 error. Forced tool use requires the model to call a tool. Prefill supplies the opening text of the model's reply. Sampling parameters adjust how output tokens are chosen. These three are examples rather than a complete list, so other settings in a request to Claude Opus 5.6 may also deserve a check.